**Decision guide: choosing a skill in Review Replies for Etsy**

Five skills, each a named task with its own intended use, are included in the Review Replies for Etsy plugin for Claude: `buyer-follow-ups`, `handle-bad-review`, `reply-to-reviews`, `review-patterns` and `use-reviews-in-listing`. Ordinary public replies belong to `reply-to-reviews`. The questions below sort out the other four, following the descriptions on the plugin's marketplace page.

**Did a review arrive with 1, 2 or 3 stars, or has one left you upset?** That situation calls for `handle-bad-review`. It responds calmly to a negative or unfair review and supplies two texts, one a public reply and the other a private message to the buyer.

**Do you want to follow up on orders or thank the people who bought from you?** Choose `buyer-follow-ups`. It identifies the Etsy buyers who are due a message, for instance a shipping note, a review request or a thank-you, and it has the wording ready to send.

**Are you asking what customers say overall?** Requests for review insights or common complaints go to `review-patterns`. Its summary reports what buyers praise, what they complain about, and what needs fixing in the packing or the listing.

**Is the goal a better description or FAQ?** Pick `use-reviews-in-listing`, which improves a listing with material from Etsy reviews. It borrows buyers' own words, fixes facts that were unclear, and answers the questions that commonly come up.